The page for Anthropic's webinar "Modernizing Legacy Code with Claude Code" opens with a claim: "Most modernization programs stall before the new system ships." Anthropic points to three problems. Legacy code is poorly documented, the people who wrote it have moved on, and simply understanding what the code does can cost more than rewriting it. Anthropic's position is that agents change this.